**Q: Synthetic customer questions for testing a support bot: shouldn't they be formal and complete, so the test is clean?**

Realism points the other way. The Claude Cookbook recipe "Generate synthetic test data for your prompt template" (August 2024) has Claude plan each template variable, or placeholder, before generating a value. In the sample output of that Python notebook, which sets the model to `claude-sonnet-5-5`, the plan for the support template's QUESTION variable was a message that a human customer would type into a chat widget or support form. It was to be casual, one to a few sentences long, and perhaps a bit frustrated or missing context. The generated question matched that tone, describing boots as "the heavy ones, they're like 45 lbs I think??"